# Intended-early and unintended-early compared

Stage 2 of the attack-surface-analysis skill in the Claude Security plugin for Claude Code is the early reachability audit. It calls a code path "early" when the path is reachable before one of three boundaries: authentication, victim interaction, or the protocol state transition that should gate it. Early items are then sorted by intent, and the two main classes are handled differently.

| | Intended-early | Unintended-early |
|---|---|---|
| Test | The function requires running before the boundary. | Nothing about the function requires early execution. |
| Reason it is early | A credential must be parsed to check identity, and a hello must be parsed to negotiate a session. | Dispatch structure, a missing or late guard, or an ordering accident exposes it. |
| Status | It heads the audit-attention list, since it cannot be moved. | It is a finding. |
| Where it is kept | Its trace goes in `inventory.md`. | Its record goes under `findings/`. |

Libraries and frameworks have a rule of their own. The audit takes the documented default posture as the developer's intent, so code that runs early because the embedding application configures no boundary falls in the intended-early column and is noted as such.

The inventory is ranked by three keys in sequence. Exposure comes first: an item early against more boundaries ranks higher, and pre-authentication 0-click paths, which need neither a credential check nor victim interaction, sit at the top. Within an exposure tier, the count of sensitivity properties decides the order, and the complexity measures come after that.

The split between `findings/` and `inventory.md` lets every claim be checked against its trace, whichever class the item belongs to. The stage's report is delivered separately, as Claude's final message, and it stands alone.